ANJU Singapore Property Search is a Claude plugin listed in the Claude marketplace. It lets a person search, compare and check Singapore homes on ANJU, the site at anjuspace.com, from inside a conversation. Both homes for sale and homes for rent are covered, and the property types are HDB flats, condos, executive condos and landed houses.